**The Prompt suggestions toggle**

**Prompt suggestions** is a toggle in Claude Desktop, found under **Settings > Code** or **Settings > Claude Code**. It governs the gray suggested next prompts that Claude Code can show in the Code tab's prompt box after a reply. Switching it off stops those suggestions in local, SSH, and WSL sessions. The change is not instant for a running session: each session drops the suggestions the next time it starts.